**Telling the Claude API which work item to stop**

A stop request has to say where the work lives and which unit of work is the target. The beta Stop Work endpoint of the Claude API takes both answers from the URL path and not from the JSON body. The segment after `/v1/environments/` names the environment, and the segment after `/work/` names the item being stopped. These two string values are the path parameters `environment_id` and `work_id`, as in `/v1/environments/{environment_id}/work/{work_id}/stop`.